Self-hosted Claude Desktop deployments gained web search on 2026-06-25, when v1.15962.0 shipped for third-party (3P) setups. An admin picked the search service in managed config, choosing among Brave, Tavily and Exa or pointing to a custom endpoint. Users could then reach the web from Cowork as well as from Code. The managed built-in tool behind this was named `websearch`.